# "But we only have twelve tools": a conversation about a Claude API 400 error

Two engineers discuss a failing request that uses strict tool use, the structured outputs feature enabled by setting `strict: true` on a tool.

**Priya:** Our travel-booking request returns a 400 with `Schema is too complex for compilation.` It has twelve strict tools. I thought the cap was 256.

**Tomas:** It is: 256 tools with `strict: true` per request, and that is the only explicit limit. Some rules and limits differ on Claude 5.5 and earlier models, so confirm which model we call.

**Priya:** Why limit anything?

**Tomas:** The API compiles our JSON schemas, and more complex ones take longer. The limits guard against excessive compilation times.

**Priya:** Then which limit did we break?

**Tomas:** An internal one, on the size of the compiled schemas. A request can satisfy the explicit limit and still exceed those.

**Priya:** No single tool looks large to me.

**Tomas:** The message is about combined complexity. It says that our schemas together go beyond what can be compiled efficiently. Our itinerary tools have nested objects, union types, and plenty of optional parameters. Those features, along with the number of tools, interact in ways that can make the compiled result disproportionately large.

**Priya:** Should I add a retry?

**Tomas:** Retrying later is the response for the 429 and 529 compilation errors on JSON output schemas. For this 400, the fix is to reduce the schema's complexity.

**Priya:** I'll start by reviewing the nesting, the unions, and the optional parameters, and by checking whether this request needs all twelve tools.